**Model and platform availability of the computer and browser toolsets**

`computer_toolset_20260801` (computer use) and `browser_toolset_20260801` (browser use) became available on the Claude API on August 19, 2026, and on Google Cloud on August 20, 2026. On both platforms, the releases named the same five models: Claude Fable 5, Claude Mythos 5, Claude Opus 5, Claude Sonnet 5, and Claude Opus 4.8. Requests on Google Cloud use the same `tools` entries as requests on the Claude API.